To get through a backlog, a build engineer raised the number of Claude Code cloud sessions that one container may serve. Her runner, which clones github.com repositories through Anthropic's git proxy, now exits at launch.

In Claude Code self-hosted environments (public beta, Team and Enterprise plans), a runner started with `--use-anthropic-git-proxy` and a capacity above one fails to start and prints a line like this, shown without its timestamp and `[self-hosted-runner]` prefix:

```text
[runner:fatal] --use-anthropic-git-proxy requires --capacity 1 (the proxy URL is per-session and linked worktrees share origin). Omit --use-anthropic-git-proxy or set --capacity 1.
```

The two settings conflict because the proxy URL is per-session while linked worktrees share origin. She can set `--capacity 1` and keep the proxy, or omit `--use-anthropic-git-proxy` and keep the higher capacity. For production, `--capacity 1` with the default `--drain-grace-sec 0` is recommended, so each container serves exactly one session.